Doctolib is one of three companies featured in the Code with Claude London session "Building AI-native at enterprise scale: monday.com, Doctolib and Delivery Hero." The session description says that Doctolib governs Claude Code across its entire healthcare engineering organization. That organization-wide governance of Claude Code is presented as Doctolib's bet on Claude, distinct from the approaches taken by the other two companies in the session.